The `/build-dashboard` skill belongs to Anthropic's Data Analyst plugin, in the GitHub repository anthropics/knowledge-work-plugins, and it generates self-contained interactive HTML dashboards. Its color system is a set of CSS custom properties (variables whose names start with `--`) declared on `:root`. They fall into five commented groups: background layers, text, accent colors for data, status colors and spacing. Other rules read them with `var(--name)`. The excerpt shows two of the variables and one rule that uses them.

```css
:root {
    --bg-primary: #f8f9fa;
    --text-primary: #212529;
}

body {
    background: var(--bg-primary);
    color: var(--text-primary);
}
```